**Decision guide: protecting a shared memory store from self-hosted sessions**

Several Claude Managed Agents (beta) sessions can draw on one memory store, for instance a style guide that editors maintain. In a self-hosted sandbox, the SDK's `EnvironmentWorker` copies the store to disk and syncs it. Three mechanisms limit what a session can do to the stored content, and they cover different risks.

**The agent should never change the store.** Attach it with `access: "read_only"`. The `write` and `edit` tools then refuse changes under its directory, and these refusals are the only memory errors an agent ever receives, delivered as tool errors. Nothing is uploaded, and the memory-store endpoints also reject writes made with the session's `secret`. The gap is `bash`: shell commands can still alter the local files. Such edits never sync, and the next remote change overwrites them.

**The agent may write but should never remove entries.** Keep the store writable and set the worker's delete-propagation option (`memory_sync_deletions` in Python, `memorySyncDeletions` in TypeScript, `MemorySyncDeletions` in Go) to `"disabled"`. If you expect to allow deletion later, `"log_only"` shows what the default `"enabled"` mode would remove after a later sync confirms a file is still gone. Uploads continue in every mode, so this option does not stop content edits.

**Two writers may touch the same file.** The outcome here is fixed in the store's favor. When a file changed both locally and remotely since the last sync, the worker retains the store's version, replaces the local file and logs a warning. The `write` or `edit` call reports success and the agent gets no error, so the worker log is where the conflict shows up. The agent can re-read the file and apply its change again.